Fixing `no encryption key is configured` during a Docker Compose rollback of self-hosted Claude Managed Agents takes four steps, in this order:

1. Copy the `CMA_STORE__CREDENTIALS_ENCRYPTION_KEY` line from the new `.env` to the old one.
2. Run `docker compose down` in the old Compose directory.
3. In the new Compose directory, start `cma-server` and run its `reseal` command.
4. Redeploy the old release.

Step 3 encrypts any secrets that remain unencrypted. It's required because a server with a key can't use those secrets.